The Python `update` method under `client.beta.organization.claude_tag.bundles` sets the instructions of a Claude Tag Bundle, a named set of access for Claude in Slack. Its first argument is the Bundle's `capp_` ID, and the `instructions` keyword carries the text. That text replaces the existing instructions, and an empty string clears them. The method belongs to the Claude Tag API beta, for Claude Enterprise organizations only.

```python
client = anthropic.Anthropic()

bundle = client.beta.organization.claude_tag.bundles.update(
    "capp_011CZkZjLP1cWxj5EtMmdgbq",
    instructions="Look for an open issue before you file one.",
)

print(bundle.instructions)
```